Timing differs between the two exports that protect content from loss. If eDiscovery needs chats and files longer than the organization's claude.ai retention policy keeps them, the deadline is the end of the retention window. If content has to survive deletion (a legal hold is one example), chat, file, artifact and remote session content should be archived at ingestion. Both exports exist because the Compliance API has no way to return content once retention has removed it or it has been deleted.